A nonprofit's new operations director inherits Claude in Slack from a predecessor who left no notes. As an Owner, he searches Slack's settings for a way to control direct messages and finds nothing useful.

After launch, Claude Tag (Claude in a team's Slack channels, on Team and Enterprise plans) is managed from claude.ai's Organization settings › Products › Claude Tag. The page holds:

- the enable switch for the organization
- the `Who can tag Claude` row, whose `Edit` chooses who may use Claude Tag
- the `Direct messages` row, whose `Edit` opens the `Allow direct messages` toggle
- the included-usage meter, if the organization started on a promotion
- `Claude’s access`, whose `Channels` tab has a page for Slack and for each workspace and channel

For his question, he clicks `Edit` on the `Direct messages` row.